**`read_page` and its `filter` parameter**

`read_page` is a member of `browser_toolset_20260801`, the Claude API's browser use toolset that your application runs in its own browser. It returns the page's accessibility tree as text and tags each element with a reference such as `[ref_2]`. The optional `filter` decides which elements appear. With `filter` omitted, the result holds every visible element. With `"interactive"`, it holds only visible interactive elements. With `"all"`, it also includes elements outside the viewport.

```json
{ "filter": "interactive" }
```